The proxy at Noor's accounting software company asks for a username and password before it lets traffic through. She has pointed Claude Code at the proxy's address but can't see where the login details go, and a colleague suggests saving them in the team's setup script.

When a proxy requires basic authentication, Claude Code takes the credentials inside the proxy URL, placed ahead of the host name:

```bash
export HTTPS_PROXY=http://username:password@proxy.example.com:8080
```

Noor should decline her colleague's shortcut. Passwords should not be hardcoded in scripts; environment variables or secure credential storage are the places to keep them. She sets the variable before launching Claude Code, because shell variables are read once at startup. This URL form is for basic authentication. Proxies that need NTLM or Kerberos are better served by an LLM gateway service that supports the method.